The string shorthand `agent: "agent_abc123"` in a `POST /v1/sessions` request for Claude Managed Agents (beta) selects the latest version of that agent. An agent is a persisted config that gains a new version when an update changes it, so the same string can resolve to a newer version after an update. The field accepts two forms:

```
agent: "agent_abc123"                  latest version
agent: {type: "agent", id, version}    one specific version
```

Choosing a particular version requires the object form.